**Questions and answers: what looks different after updating to Claude Code 2.1.336**

*Why is a model missing from `/model`?*
The `/model` menu now leaves out retired models. It makes one exception, which is the model currently in use.

*I answered No to the `--add-dir` trust prompt and the session still opened. Is that intended?*
Yes. Answering No at that startup prompt now starts the session without the directory in most cases, instead of exiting. Esc remains the way to exit.

*Can I find a command in `/help` without reading every line?*
The command lists in `/help` gained search in this version.

*What else is new for Desktop and Remote Control?*
On macOS and Linux, Claude Code Desktop's terminal has clickable file names and labelled links. From Remote Control, you can answer the permission prompt of an in-process agent teammate.

*Why does my chart say it is simulated?*
The bundled dataviz skill now puts that mark on the chart itself when the values are made up. It also limits a bar's end label to one number.

*What did the VS Code extension add?*
The error box on the sign-in screen has a "Try again" button, and a "Sign in again" link appears in the error shown after your organization's sign-in has ended. Two more controls belong to the extension's new look: "Request" on MCP tool rows shows what Claude asked the server, and "Open in editor" on the image preview shows a screenshot at full size in an editor tab.